**At what size should a Rust request switch to streaming?**

*I've always treated streaming as purely a user-interface choice. My Rust service generates long reports with Claude and nobody watches them being written. Can I stay on `create()` whatever the output limit?*

Only up to a point. In the Claude API Rust SDK, stream whenever `max_tokens`, the request's output limit, is above 21,333. With the default timeout, the non-streaming `create()` fails for such a request before sending it. Use `create_stream()` for those reports:

```rust
let params = params.max_tokens(64000);
let mut stream = client.messages().create_stream(params).accumulate().await?;
let message = stream.final_message().await?;
```

Since nobody is watching the output, you don't need an event loop. `accumulate()` makes the stream build the final message, and `final_message()` returns it complete.